Last month a print shop's developer clicked through the Claude Console to link a proofreading worker's Okta identity to the Claude API. A second worker is coming, and he would rather script the setup, but he wonders whether he must learn a different set of values.

He does not. For Workload Identity Federation (WIF) with Okta, which exchanges an Okta JWT for a short-lived Anthropic access token, the federation issuer and federation rule take the same values whether they are typed into the **Connect workload** wizard or sent to the Admin API. The issuer still carries `name`, `issuer_url` and `jwks`. The rule still carries fields such as `issuer_id`, `match`, `target` and `workspace_id`.

One prerequisite concerns the person doing the setup: he needs permission to create service accounts, federation issuers and federation rules in the Claude Console for his Anthropic organization.